**Annotated quotations from Anthropic's Jane Street case study**

Anthropic's case study of the global trading firm Jane Street includes several statements about Claude. Each is given here with its context.

**"research taste"**
This is Jane Street's phrase for what sets Claude Fable apart, defined as the judgment to pursue reasonable strategies and produce thoughtful work. The case study pairs it with three behaviors of the agents: checking their own work, taking on more complex projects and keeping long-term goals in focus.

**"state of the art on trading intuition"**
Craig Falls, Jane Street's Head of Quantitative Research, used these words for Claude Fable 5.1's showing in the firm's internal benchmarks. He also said that Fable 5.1 solved more of the firm's coding problems than Fable 5 or Opus 5.

**"While prior models became hard to follow the longer they worked, Fable 5.1 remains readable over long, multi-step tasks."**
Falls is again the speaker, and his subject is how easy the model is to follow during extended work.

**"We've always had more ideas than we've had the bandwidth to execute on. Agents like Claude have dramatically improved our velocity, multiplying the impact each person can have."**
This quotation closes the case study. Elsewhere the study reports that increasingly reliable results are leading Jane Street to bring agents deeper into research, and that designers often write production-ready feature code and hand it directly to developers for merging.